Rosa's shift at a payments company ends in twenty minutes, and a new alert has just appeared in Slack. Her instinct is to type "@Claude look at this". A colleague in another time zone will inherit the problem, so she wants useful groundwork left where he will find it.

Two phrases make a Claude Tag alert investigation work for her. "When it started, what changed around then" points the work at diagnosis. "Post findings here" keeps the trail in the alert's thread for whoever picks it up. She replies in that thread:

```text
@Claude investigate this alert: when it started, what changed around then, and what you'd look at first. Post findings here.
```

Her colleague later opens the thread and reads the findings. The channel needs a Monitoring connection, such as Datadog, Sentry or PagerDuty.